An office manager, a data analyst and a graduate student compare wish lists over lunch. The manager wants Claude to stick to company document templates. The analyst wants reliable help with Excel formulas and PDFs. The student wants her notes organized her own way every time.

All three fit what Anthropic recommends Skills for. Skills are folders of instructions, scripts and resources that Claude loads when relevant, and Anthropic's March 5, 2026 guide "Skills explained" says to choose them when Claude needs to perform specialized tasks consistently and efficiently. It names three areas. Organizational workflows cover brand guidelines, compliance procedures and document templates, which is the manager's case. Domain expertise covers Excel formulas, PDF manipulation and data analysis, which suits the analyst. Personal preferences cover note-taking systems, coding patterns and research methods, where the student's request belongs.